Web search is one Claude feature that benefits from location data. On a consumer plan such as Claude Free, Pro or Max, a user can ask Claude to find local results through web search, and Claude may then use the IP address to determine a coarse-grained location at the city/region level. This use is optional, and it does not apply if the user has disabled it.